A QA analyst named Imani wrote a script to show how much an MCP server's load results moved between two builds. It breaks on failures: last week none of the calls failed, this week a few did, and dividing by zero gives no usable percentage.

The MCP Inspector's baseline comparison already handles this. A CLI load run given `--load-baseline baseline.json`, a summary saved from an earlier run, compares four figures. Three are compared by relative change: p50 latency of the successful calls, p99 latency of the successful calls, and `okThroughput`, the number of successful calls per second. The fourth, the error rate, is compared in percentage points. A healthy baseline's error rate is usually `0`, and any relative change from zero is infinite, so a difference in points is used instead.